**Thirty `tool_result` blocks in a row went back to Claude, and the prompt cache still hit. I expected a miss past 20 blocks. Fluke?**

That is the intended behavior on the Claude API. The prompt caching lookback, the backward search from your `cache_control` breakpoint for an earlier cache write, is limited to 20 positions, but positions and blocks are not always one to one. A run of consecutive `tool_use` blocks counts as a single position, and a run of consecutive `tool_result` blocks also counts as one.

Your thirty results used one position, and the consecutive calls that produced them used another. A turn with many parallel tool calls therefore does not push the previous request's entry out of the window on its own. Other blocks added since that entry still count toward the 20.